In the cash-flow-snapshot skill from Anthropic's Small Business plugin, the five supported ledgers (MYOB, NetSuite, QuickBooks, Xero and Zoho Books) are treated as peers. The skill uses whichever one is connected. If two are connected at once, it directs Claude to ask the user which is the source of record and to take the totals from that ledger only.